Suppose your app's UX limits users to a set of tasks, or you can already picture exactly which steps Claude should take to solve a problem. Either condition is a reason to lay out a predetermined series of Claude API calls instead of giving Claude a goal and tools and leaving the approach to it. That predetermined series is a workflow, and the alternative being passed over is an agent.